**A plugin in daily use with no download on record**

Rafael, an analyst at a retailer, is puzzled. A colleague switched on a Claude plugin, uses it every day, and still never shows up in his tally of plugin downloads.

The tally relies on `claude_plugin_downloaded` in the Compliance API's activity feed, and that type has three gaps. Re-syncs are not recorded. Fetches that only display the plugin's files in the browser are not recorded either. And when a member enables a plugin in Claude, the event is already on the feed as `claude_plugin_enabled`, so a client's later background-sync delivery of that plugin is not recorded again. The colleague fits the third case. Rafael widens his query to catch such members:

```http
GET /v1/compliance/activities?activity_types[]=claude_plugin_downloaded&activity_types[]=claude_plugin_enabled
```